# Worked example: which hosts can each listed agent fetch?

A team builds a multiagent session in Claude Managed Agents (beta, `managed-agents-2026-04-01` header). The agent that the session runs restricts `web_fetch` with an allow list, and it calls three agents named in the `predefined_agents` list of `subagents`. The JSON fragments show only the domain field of each `web_fetch` entry.

Session's agent:

```json
{"allowed_domains": ["example.com", "example.org"]}
```

Two rules decide the result. A host must be covered by every applicable `allowed_domains` list, and all `blocked_domains` lists add together. A listed domain also covers its subdomains.

**Agent A**

```json
{"blocked_domains": ["api.example.com"]}
```

Setting a block list does not release Agent A from the session agent's allow list. It keeps `example.com` and `example.org`, with `api.example.com` removed from within them. `docs.example.com` remains reachable.

**Agent B**

```json
{"allowed_domains": ["docs.example.com", "example.net"]}
```

Agent B reaches only hosts that both lists cover. `docs.example.com` qualifies, since `example.com` covers it. `example.net` does not, because a listed agent can narrow a tool's reach but never widen it. The bare `example.com` is also unreachable, as Agent B's own list does not cover it.

**Agent C**

```json
{"allowed_domains": ["example.net"]}
```

No domain is common to Agent C's list and the session agent's list. `web_fetch` is not removed from Agent C, but all of its calls fail with a `url_not_allowed` error containing the text `no domain is permitted`. The model is told the same thing through the tool description.

Agent C's failure is avoided by keeping each listed agent's `allowed_domains` within those of the session's agent. The team can either give Agent C a domain such as `example.org` or include `example.net` in the session agent's list.